**Q: We're on Claude Enterprise and I need to sign out one of our owners, but the API answers 403 with `cannot_sign_out_owner`. Is there any way to do it?**

There is in your case. In the Claude platform's beta organization Users API, `cannot_sign_out_owner` (HTTP status 403) means the member is an owner or has owner permissions, and the API key or token you used cannot sign them out. In a Claude Enterprise organization, an API key with the `write:members` scope can. Send the Sign Out User request with such a key:

```
POST /v1/organizations/users/{user_id}/sign_out
```

This does not extend to the organization's primary owner. That case returns `cannot_sign_out_primary_owner` with HTTP status 400, and no API key or token can sign the primary owner out.